**Q: Someone mentioned that Stripe thinks about AI adoption in "quadrants." What are they, and where is Stripe trying to end up?**

The framing belongs to Scott MacVicar, who leads Stripe's developer infrastructure team and described it in Anthropic's customer case study on Stripe's Claude Code deployment. His four quadrants are humans only, humans with agents, agents with humans, and agents only. At the time of the case study, Stripe was moving work into the two mixed categories. "We're pushing things into humans with agents and agents with humans," MacVicar said. The fourth category was an aim and had not been described as reached: "The desire is to get to that top quadrant of agents only."